**Do I have to make an API call to learn whether my Java class produces a schema that Claude's structured outputs accepts?**

You get a first check without one. Structured outputs support only a subset of the JSON Schema language, and the Claude Java SDK automatically generates a schema from your class to align with that subset. Calling `outputConfig(Class<T>)` then runs a validation check on the schema derived from the class you pass. This is local validation, and it sends no request.

A second check, remote validation, happens on the server: the Claude API also validates the JSON schema when it receives your request. The two checks can disagree if your SDK version is outdated, in which case local validation might reject a schema that the API accepts.